Patterns and Plans & Goals are two of the six data scopes, or categories of readable data, in the Find Your Great connector for Claude. Patterns covers recurring strengths, growth areas, reputational traits, and the dated moments that evidence them. Plans & Goals covers team goals, development plans and personal narratives. The user chooses on the consent screen whether Claude gets either one.